Suppose a Messages API request on Microsoft Foundry needs the latest version of Claude's web fetch tool, defined like this:

```json
{"type": "web_fetch_20260318", "name": "web_fetch"}
```

Whether that version is supported comes down to who hosts the deployment. Azure hosting allows nothing beyond the basic `web_fetch_20250910`. The option with no version limit is a Foundry deployment hosted on Anthropic, where the tool for retrieving webpages and PDFs is offered on every model and in every version.